**Is there a CLI command that shows which sessions are still active? I need them all finished before a self-hosted Claude Managed Agents upgrade.**

Yes, and it's the same on Kubernetes and Docker Compose. First stop your clients from sending messages. Then open a second terminal, separate from the one where you run `kubectl` or Compose commands, and point it to your own self-hosted server. Run this there:

```bash
ant beta:sessions list --status running
```

Repeat the command until no session is running. A session that doesn't finish by itself is handled by interrupting the agent. Keep the server up throughout, since sandboxes stopped without a running server lose the memory store files that they haven't saved.